**Worked example: preparing a custom connector for Research on Claude**

Priya wants Claude to investigate why a product launch slipped. Her project tracker is connected through a custom connector, which links Claude to a remote MCP (Model Context Protocol) server hosted on the internet. She plans to use Research, the Claude feature that deeply investigates a query by searching through hundreds of internal and external sources.

First she lists what the connector's tools can do. The server's developer defines that, and tools can read data, create, modify, or delete data in the connected application, or take actions on the user's behalf. Her tracker's server offers tools that read tickets and tools that edit or delete them. Claude can reach only the resources she gave the server permission to access, but that permission includes changing tickets.

This matters because, during the research process, Claude can invoke connector tools automatically without further approval. Priya opens the "Search and tools" menu and disables every tool that can take write actions. She also turns off tools that have nothing to do with this conversation.

When Claude shows its approval request, she reads it carefully to see which tools she is allowing Claude to invoke. She also considers the effect on the tracker, since Claude may send a large number of requests to her connectors.

Some of her notes are available only through a local MCP server that runs on her laptop. She does not count on those tools for this job, because advanced research is not currently able to invoke tools from local MCP servers.